# Design note: an open verdict on an MCP Agents Extension

The charter of the Agents Interest Group (Agents IG), a Model Context Protocol (MCP) community group, sets up an evaluation whose answer is not fixed in advance. Readers who expect the group to be writing an Agents Extension, a possible MCP extension for agent-backed systems, should note that whether one is needed at all is the question under study.

**What is left undecided.** The charter does not predetermine where inference or agent loops run. It also does not predetermine whether a given capability belongs in Tasks, in an Agents Extension, or in existing MCP primitives. The group evaluates those questions through its discussions.

**What counts as evidence.** The Agents IG asks which remaining gaps for agent-backed systems require protocol support, and it bases its recommendations on production use cases and prototypes. It develops proofs of concept with a narrow scope, and it does so where they help choose among introducing an Agents Extension, evolving Tasks, and relying on what MCP already provides. Any proposed agent protocol surface is evaluated through prototypes and implementation feedback before it is advanced.

**What gets published.** The planned output is an evaluation of whether an Agents Extension is needed to complement Tasks, supported by documented use cases and relevant prototype evidence. On the basis of that evaluation, the group does one of three things:

1. It recommends evolving Tasks.
2. It recommends an Agents Extension.
3. It documents how existing MCP primitives are sufficient.

The third outcome matches a path named in the group's mission, which includes documenting how existing primitives should be used consistently, next to recommending protocol evolution and creating additional extensions.